Claude for Word now lists the edits it makes to a counterparty's markup as tracked changes, gathered in one place. A counterparty's markup is the set of revisions the other party has marked on a document. Because Claude's edits are listed together, the user can accept or reject each one individually.